A greeting-card verse writer gives up on its cache credit too early. After a refusal, it resends an exact copy of the request to a fallback Claude model with the refusal's token, gets a 400, and throws the token away. The error follows this pattern:

```text
fallback_credit_token: {fields} must be omitted from the retry to redeem the token
```

With fallback credit (beta on the Claude API, header `fallback-credit-2026-07-01`), a retry normally has to match the refused request. This message marks the exception: the fallback model doesn't accept some settings that the refused request used, and the API names them where `{fields}` stands. The token is still good. The app should remove the listed fields, leave everything else as it was, and resend with the same token, which expires after 5 minutes.